`initial_events` holds the events that start each session's work in a Claude Managed Agents scheduled deployment (beta). At least one is required, and it is either a `user.message` or a `user.define_outcome`. When a deployment file is used with `ant apply`, the text below the frontmatter becomes the `user.message`. In Python, the argument looks like this:

```python
initial_events=[
    {
        "type": "user.message",
        "content": [{"type": "text", "text": "Run the weekly compliance scan."}],
    },
]
```